**AWS Web Search: What the Plugin Is and Where Its Searches Run**

AWS Web Search is a plugin in the Claude marketplace, listed at claude.com/marketplace/plugins/aws-web-search. Its listing summarizes it in one line: "Current, cited web results for Claude from an Amazon-operated web index, served through your own AWS account." That line makes three points. The results are current, they can be cited, and they come from an index that Amazon operates while the requests pass through the user's AWS account.

The service underneath the plugin is Web Search on Amazon Bedrock AgentCore. Through it, the plugin supplies Claude with current information from the web. The route a query takes is specific: each search goes through an AgentCore Gateway located in the user's own AWS account. Queries are served inside AWS and are not sent on to a third-party search engine.

What comes back has a fixed set of parts. Every result carries four of them:

1. a title
2. a URL
3. a publication date
4. an extract relevant to the query

According to the listing, these parts are what allow Claude to cite every claim.

The plugin lists a single tool, whose name contains three underscores between its two halves:

```
amazon-web-search___WebSearch
```